A model id that carries a region prefix, and in older cases a date and a trailing `-v1:0`, is an inference-profile id from your AWS account's catalog, and it belongs to Bedrock's Invoke API. A dateless id shaped like `anthropic.<SERVED_MODEL>` belongs to the other Bedrock endpoint, Mantle, which has its own model lineup and speaks the Messages API. The deployment guide for Claude Commerce Agents (`anthropics/commerce-agents`) draws this distinction for configuring model fields on Bedrock.